**I'm watching `review-cases/`. Is one notification per EFS bucket enough?**

*Platform on Google Cloud, and I want everything reviewable to reach our ticket queue.*

You need a second one. Each Enterprise Frontier Safeguards (EFS, beta) bucket gets a Pub/Sub notification for `review-cases/` and another for `review-notices/`, so you miss neither a Safety Case nor a Safety Notice:

```bash
gcloud services enable pubsub.googleapis.com --project=BUCKET_PROJECT_ID

gcloud storage buckets notifications create gs://YOUR_BUCKET \
  --topic=efs-cases --event-types=OBJECT_FINALIZE \
  --object-prefix=review-cases/ --project=BUCKET_PROJECT_ID

gcloud storage buckets notifications create gs://YOUR_BUCKET \
  --topic=efs-cases --event-types=OBJECT_FINALIZE \
  --object-prefix=review-notices/ --project=BUCKET_PROJECT_ID
```

Both publish to the `efs-cases` topic whenever a file is added or updated. For alerts to reach your queue, create a subscription for your ticketing or on-call tool.